A university neuroscience professor runs a group of eight students and postdocs. She would like them all working with the same AI assistant, but she assumes that group subscriptions are aimed at drug companies and that a campus lab would not qualify.

Anthropic's Claude for Life Science Teams page says that the Claude Team plan for research labs is now available for nonprofits and academic institutions. A university lab like hers belongs to an academic institution, and a research group at a nonprofit falls under the other named category. The same page describes the general Team plan as being for collaboration across organizations, listing life sciences plugins and skills, Claude Code, single sign-on, and central billing and administration. Usage limits apply, and prices and plans are subject to change at Anthropic's discretion.